`admin_api_key_actor` carries `admin_api_key_id`, `ip_address` and `user_agent` in the `actor` field of an activity from the Claude Compliance API Activity Feed. This `actor.type` value appears when an organization admin used an Admin API key to manage users, invites, workspaces or API keys. Calls to the Compliance API made with an Admin API key are logged as `api_actor` instead.